**I removed a plugin in Claude that came with some skills and a connector. That cuts off the connector as well, correct?**

It doesn't. When a plugin packages skills together with a connector, removing the plugin leaves its connector connected. You need to disconnect the connector separately, as a second step.

To locate it, use Claude's Plugins page, where plugins, skills, and connectors are managed together and a quick filter narrows the list to connectors. That page is on the web and in the Claude Desktop app. Free, Pro, Max, and Ultra plans have it now, Team plans start receiving it on November 30, 2026, and Enterprise plans get it in the following weeks.